**Q: Is there a way to let people ask questions about what was said in a Zoom meeting from inside a Windows app?**

Zoom's AI Query feature does this. It is one of the AI Companion features in the Zoom Meeting SDK for Windows, and it lets users ask questions about meeting content and get AI-generated answers. The entry point is `IMeetingAICompanionQueryHelper`, obtained by calling `GetMeetingAICompanionQueryHelper()` on the `IMeetingAICompanionController`. The Zoom plugin's example in Anthropic's knowledge-work-plugins repository gets the controller from the meeting service first and returns early if either pointer is null:

```cpp
IMeetingAICompanionController* aiCtrl = meetingService->GetMeetingAICompanionController();
if (!aiCtrl) return;

IMeetingAICompanionQueryHelper* queryHelper = 
    aiCtrl->GetMeetingAICompanionQueryHelper();
if (!queryHelper) return;
```